**Handing Claude Code an input too big to pipe**

Content larger than 10MB should be saved to a file whose path is then named in the prompt. Piping that much data into a non-interactive Claude Code run does not work: the command stops, reports a clear error, and returns a non-zero exit status. The limit behind this is the cap that `claude -p` places on piped stdin, which is 10MB.